The date on which you fetch an Access Transparency log checkpoint determines whose signatures you insist on. Look up which keys the Published key fingerprints table has signing that day; the key set returned by the Compliance API has no say. Keys with unsupported algorithms come off the list, and the ML-DSA-65 key stays off for fetches before February 12, 2027. If the day is a planned rotation's switch date, the checkpoint itself names the old or the new ECDSA key, and that named one is demanded. The result is the set of required keys for this beta log.